Only one limit applies when a script downloads transcripts of Claude Code sessions captured on users' machines: the shared 600 requests per minute, counted per parent organization across all `/v1/compliance/*` endpoints. Those transcripts come from the Compliance API local session endpoints. If the same script moves on to remote sessions, such as those in the new projects experience, staying under the shared figure is no longer the only constraint, since the remote session endpoints add a second request budget on top of it.